# Decision Guide: Skills, Schedules and Sharing for Product Metrics in Claude Cowork

Skills in Claude Cowork's Product Management plugin are invoked with slash commands. The right move depends on what you need from them.

**You need to understand why a number changed.** Use `/metrics-review`. It reviews and analyzes product metrics with trend analysis and actionable insights, and its structure already runs from finding the anomaly, through segmenting to the driver of the change, to writing the story.

**You need to brief people.** Use `/stakeholder-update`, which generates an update fitted to its audience and cadence.

**The plugin skill does not follow your team's practices.** Treat it as a starting point. You can edit it with your own expertise or save your work as a skill of your own. This request covers both options:

```text
Make what we've done in this task so far into a skill, or edit the /metrics-review skill with my feedback.
```

**The same question arrives every week.** Create a scheduled task, either by asking Claude or by opening Scheduled in the sidebar:

```text
Set up a scheduled task for every Monday at 7am: run /metrics-review for the prior week, write the narrative and charts to Product/metrics/<week>, and flag anything that moved more than 10% week over week.
```

**Several PMs write the readout.** Share your customized `/metrics-review` with them. It carries your metric definitions, your segment order and your narrative format, so any PM can answer "why did this move" in your structure, and the weekly readout stays consistent regardless of whose number it is.